A stale signature, a wrong role, an inexact meeting number or passcode, and an auth path that does not match the join or start path (attendee versus host) are the things to rule out when an Android app initializes the Zoom Meeting SDK successfully and then fails the moment it tries to join. This checklist comes from the Zoom plugin for Claude, a partner-built plugin in anthropics/knowledge-work-plugins, whose Android troubleshooting guide files it under the heading "Init succeeds, join fails immediately."